**Do Skills really cut token use by 98%?**

*A colleague told me Claude Skills save 98% of tokens. Can I budget for that on every Excel request?*

Don't budget that way, because the 98% figure covers the initial context only. Once Claude uses a skill, its full instructions get loaded. The Claude Cookbook Skills tutorial of October 14, 2025 works through a formatted Excel file as its example. Without Skills, explaining all the Excel features upfront takes about 8,000 tokens. With Skills (a beta feature on the Claude API), you begin with minimal metadata overhead and spend about 5,000 tokens only when the Excel skill is invoked. For a request that does invoke the Excel skill, the relevant comparison is roughly 5,000 tokens against roughly 8,000.